**Does `Anthropic()` support a `with` block?**

*Terse one: can the Python client be a context manager, and what happens if I don't bother?*

Yes. With the Anthropic Python SDK, the HTTP client is closed automatically when the block exits:

```python
from anthropic import Anthropic

with Anthropic() as client:
    message = client.messages.create(
        model="claude-opus-5-6",
        max_tokens=1024,
        messages=[{"role": "user", "content": "Hello, Claude"}],
    )

# HTTP client is automatically closed
```

Without a `with` block you have two other routes. You can call `client.close()` yourself at the moment you choose, which suits a client whose lifetime doesn't fit in one block. Or you can do nothing and rely on the default behavior, in which the library closes the underlying HTTP connections whenever the client object is garbage collected.